**What does spiffe-helper do, and do I have to turn on background refresh?**

spiffe-helper is a sidecar utility that keeps a SPIFFE token file current. It connects to the SPIRE Agent socket and requests a JWT-SVID, the signed workload identity token, for the audience you specify. It writes that token to a file and fetches a replacement ahead of expiry.

Daemon mode is already the default, so there is nothing to switch on, although you can write `daemon_mode = true` in the config to be explicit.

For Claude API Workload Identity Federation (WIF), the audience is always `https://api.anthropic.com`. The refetching matters because SPIRE's built-in JWT-SVID lifetime is only 5 minutes, which calls for continuous rotation.